Follow-ups and documentation after a meeting often take a long time, and Zoom shortens that work by converting meeting content into collaborative documents, wikis and plans that people can act on. Anthropic's case study on Zoom says Claude helps with this conversion. The feature where it happens is Zoom Docs, one of the capabilities the study lists for the Zoom AI Companion assistant.